The Admin API and Compliance API give Claude Enterprise admins visibility into their organization's connectors. For each connector, admins can see how it is configured, who created it, and who last updated it. As of December 9, 2026, this capability was in beta for Claude Enterprise, and HIPAA-ready organizations were excluded from it.